**Inference geography and messages to a session**

A session's inference geography has to be allowed by its workspace for the API to take your messages. In Claude Managed Agents (beta) sessions with async tools, a message that you send while the workspace doesn't allow that geography is rejected. This rule applies alongside the ones that decide, after a stop, whether your next message leaves scripts open or ends them.